Three turns belong to the application and three belong to Claude when a file gets examined and edited over the Messages API. The application opens by supplying the tool and a prompt, later runs the `view` command and returns its output, and then performs the edit and reports the outcome. In between, a supported model such as claude-sonnet-5-5 asks to view, then asks to modify, and closes with analysis and explanation. This six-step sequence is the workflow of the text editor tool.